Silence in your Security posture data is ambiguous. The expected activity might still be on its way, or the change might be of a kind that the Compliance API Activity Feed never records, so an alert built on absence is unreliable. Build each SIEM (security information and event management) rule around activities that were actually stored. Where such a rule tallies activities, for example to spot many attestation changes by one person, make sure each one contributes once by first deduplicating on the activity's `id`.